Dagster+ MCP, a plugin in the Claude marketplace that connects Claude to a Dagster+ deployment, lists five tools for assets:

```
get_asset
get_assets
get_asset_location
get_assets_locations
list_asset_checks
```

Two of the names come in singular and plural pairs: `get_asset` with `get_assets`, and `get_asset_location` with `get_assets_locations`. The fifth, `list_asset_checks`, is named for asset checks and has no singular counterpart on the listing.